Streaming a structured response is not something the `parse()` helpers of the `anthropic` Python SDK ever did, even when 0.x code passed them `stream=True`. Version 1.x therefore drops that argument from both `messages.parse()` and `beta.messages.parse()`. Non-streaming callers who wrote `stream=False` remove it and keep `parse()`. Callers who wanted a stream switch to `messages.stream()`, which accepts the same output types.

```python
# Order is a Pydantic model
client.messages.parse(..., output_format=Order)  # formerly had stream=False

with client.messages.stream(..., output_format=Order) as stream:  # formerly parse(..., stream=True)
    message = stream.get_final_message()
```